**Timeline: a long build with a progress update (async tools, Claude Messages API)**

Suppose an agent has a custom tool that builds a project and takes minutes. With async tools, available on Claude Opus 4.8 and newer models, the application can send several `tool_result` blocks for one call. Claude's call here has the ID `toolu_07`.

**Right after the call.** The next `user` message carries this block:

```json
{ "type": "tool_result", "tool_use_id": "toolu_07", "content": "Started the build. It is still running.", "status": "running" }
```

By timing it is the first result. By effect it is a running result, and that combination makes the call async. The `content` next to `status` tells Claude what the application has started.

**Partway through.** A later `user` message includes:

```json
{ "type": "tool_result", "tool_use_id": "toolu_07", "content": "Compilation is done. Linking is in progress.", "status": "running" }
```

Anything sent for a call after its first result is a late result. This one still has `status: "running"`, so it is a progress update, and the call stays open.

**When the build ends.** The application adds:

```json
{ "type": "tool_result", "tool_use_id": "toolu_07", "content": "The build succeeded." }
```

This block is late as well, but without `status: "running"` it is the final result.

Each block received two labels, one for when it was sent (first or late) and one for what it did to the call (running or final). The call counts as running from the first block until the third one is present in `messages`.

The request must also declare the wait tool in `tools`. The API keeps no connection open during a wait, measures no timeout and doesn't report which calls are running, so the application tracks the build and sends each result itself.